A finance associate spends days each month matching payments against expenses and asks what other people have actually handed to agents, and how long setup took them. Anthropic's case study on Tasklet, whose agents run on Claude, lists customer use cases that include her problem: revenue reconciliation across tools like Stripe and Ramp. The others named are intelligent email triage, multi-source research, deal desk pipelines and competitor monitoring. At the larger end, one customer built an entire multi-agent back-office system for a venture capital firm in under a week. On setup time, the evidence comes from customer feedback. Users reported working automations in minutes, compared with the days or weeks that a traditional workflow build would take.